# Questions and Answers: The First Stage of GEO/SRA Acquisition

These questions concern the opening stage of the GEO/SRA data acquisition workflow in the nextflow-development skill of Anthropic's bio-research plugin, which prepares public sequencing data from NCBI for nf-core pipelines.

**What happens before anything is downloaded?**
The workflow fetches study info. It queries NCBI/SRA, gets the metadata, detects the organism and identifies the data type.

**Which command retrieves the metadata?**
The `info` subcommand of the skill's fetch script, given a GEO study identifier:

```bash
python scripts/sra_geo_fetch.py info GSE110004
```

**What does `info` report?**
Six things: the title and summary of the study, the organism along with an auto-suggested genome, how many samples and runs there are, the data types present (RNA-Seq, ATAC-seq, etc.), an estimate of the download size, and a suggested nf-core pipeline.

**Can the result be saved?**
Yes. The `-o` option writes it to a JSON file:

```bash
python scripts/sra_geo_fetch.py info GSE110004 -o study_info.json
```

**What does the user see at the end of this stage?**
A summary covering organism, genome, data type, pipeline, number of samples and download size.

**What is the genome and pipeline suggestion based on?**
The GEO/SRA Data Acquisition reference tells Claude to suggest an appropriate genome and pipeline from the organism and the data type. Its overview example shows a human RNA-Seq study with GRCh38 as the genome and rnaseq as the pipeline.

**Where does Claude go when the data is ready?**
The reference directs Claude back to the main SKILL.md workflow once data preparation is complete.